The support channel and the sales channel both talk to Claude in Slack all day, and a community manager wants to know which one drives more spend. Counting mentions by hand told her little about cost.

The Claude API's Get Cost By Dimension endpoint (`GET /v1/organizations/analytics/cost`) can attribute cost to channels. It is in beta, so requests send `anthropic-beta: analytics-usage-cost-2026-08-24`, using an Admin API key or a key with the `read:analytics` scope. With `group_by[]=slack_channel_id`, each row's `group.slack_channel_id` is the Slack channel the usage originated from; without that grouping it is not populated.

A null value has three possible causes: usage outside Slack, some usage of Claude Tag (Claude in Slack) that has no channel recorded, and usage recorded before channel attribution was enabled. Per-channel rows may therefore miss some Slack spend.